**Writing Python types for the `attestation` object in Compliance API Security posture results. Which members are nullable, and when?**

Only `attested_at`, an RFC 3339 UTC string, always has a value:

```python
from typing import Optional, TypedDict

class AttestedBy(TypedDict):
    type: str     # always "user_actor"
    user_id: str  # starts with "user_"

class Attestation(TypedDict):
    state: Optional[str]
    attested_at: str
    comment: Optional[str]
    attested_by: Optional[AttestedBy]
```

A `null` `state` means that the attestation is in effect. `comment`, at most 2,000 characters, is `null` if none was saved or if `comments_status` is not `available`.

`attested_by` is `null` in three cases: the key holds neither `read:compliance_user_data` nor `read:org_audit`, the person's account has been deleted or is being deleted, or the endpoint does not return who attested for the organization. Null fields are still present in the response, never left out.